Priya maintains an internal dashboard for a logistics company. Her team uses a skill on the Claude API, and she wants the dashboard to show the record for one particular revision of it. The Claude API's Get Skill Version endpoint does this: it retrieves a single version of a skill.

The method is GET, and the path is `/v1/skills/{skill_id}/versions/{version}`. Priya fills in `skill_id` with the skill's unique identifier and `version` with a version ID or the literal `latest`. Requests carrying the `skills-2025-10-02` beta header address versions by Unix epoch timestamp instead.

```bash
curl https://api.anthropic.com/v1/skills/$SKILL_ID/versions/$VERSION \
    -H 'anthropic-version: 2026-10-21' \
    -H "Authorization: Bearer $ANTHROPIC_API_KEY"
```

A successful call returns a `SkillVersion` object, which her dashboard can render.